**My understanding is that the LSEG plugin's portfolio review pulls the rate curve for the portfolio's main currency. Is that how the curve step works?**

That's right. In the curve context step, the `/review-fi-portfolio` command tells Claude to call the `interest_rate_curve` tool for the portfolio's primary currency. Two tasks follow from that call. Claude computes the spread to the curve for each bond, and it assesses the curve environment. Curve context is the sixth of seven steps in the command, coming after scenario analysis and before the report is synthesized, and the report includes curve exposure among its parts. The command belongs to the partner-built LSEG Financial Analytics Plugin in Anthropic's GitHub repository anthropics/financial-services.